Error-prone spreadsheet processes gave way to consistent evaluation standards across all grant reviews, and hours of hand transcription and cross-checking of financial documents went away. A Claude Enterprise customer case study lists these among the key results at the Patrick J. McGovern Foundation. They came from Grant Guardian, the tool that the foundation built on Claude to analyze the financial materials of nonprofits.